**Q: Some external plugins are just skills and ship no plugin.json at all. How does validate-plugins check those, and does it have to pull anything out of the repo to do it?**

For a marketplace entry marked `strict:false` (skills-only) that has no `plugin.json`, step 30 of the `validate-plugins` action in anthropics/claude-plugins-community creates a stand-in. Step 30 is the external plugin validation step. Before validating, it writes a synthesized minimal manifest into the isolated clone directory using `jq -n`, a system tool. Nothing from the cloned repository is read or run to produce that manifest. After validation, the clone directory is discarded. The synthesized manifest mirrors how the marketplace loads such entries, and the step validates it instead of failing for a missing manifest.